**How does the Locked down profile in Claude Desktop on 3P handle web tools, egress and folders?**

Four keys in the Locked down security profile for Claude Desktop on third-party (3P) cover tools, hosts, folders and the collector:

| Key | Value |
| - | - |
| `disabledBuiltinTools` | `["WebSearch","WebFetch"]` |
| `allowedEgressHosts` | `[]` |
| `allowedWorkspaceFolders` | `[{"path":"~/Documents/Claude"},{"path":"~/Claude/Projects"}]` |
| `otlpEndpoint` | `<your-collector>` |

The built-in `WebSearch` and `WebFetch` tools are disabled, the egress host list is empty, two workspace folders are allowed, and `otlpEndpoint` points at your organization's OTLP collector. On a Claude apps gateway, and before Claude Desktop 19.28495.0, write the egress key as `coworkEgressAllowedHosts`. The profile is an example that you adjust for your environment.